A script in a Claude Managed Agents (beta) cloud sandbox with `limited` networking may be calling the Messages API successfully with a key that belongs to the company's second Claude organization. That call is nevertheless among those the limited-sandbox restrictions cover. It succeeds because many restricted calls are still accepted by the Claude API in the period before a specific date, and they should leave the sandbox by then. The date is December 14, 2026.